**Reading `pids.max` for a Claude Code self-hosted runner**

`pids.max` is the file that holds a cgroup's process and thread limit. For a Claude Code self-hosted runner, the process that executes cloud sessions inside your network, read it in the runner's cgroup directory and in each directory above that one. The lowest value you find is the limit in force. A value of `max` means no limit at that level, though another level can still set one. Self-hosted environments are in public beta on Team and Enterprise plans.